**`verify_mandates` custom tool (Claude Cookbook fraud review agent)**

`verify_mandates` is a custom tool in the Claude Cookbook's fraud review agent on Claude Managed Agents with MongoDB Atlas. Given a `transaction_id`, it validates the Checkout Mandate and Payment Mandate JWTs of AP2 (Agent Payments Protocol), the signed credentials proving that a user authorized a payment. It checks the signature, the constraints and double-spend. Its description, defined in Python, tells the agent when to call it and how to react:

```python
"description": "Validate the AP2 Checkout and Payment Mandate JWTs (signature, constraints, "
"double-spend). Run this FIRST. If valid=false, constraints_satisfied=false, or "
"double_spend_detected=true, reject immediately.",
```